In C#, an ordinary record or class is enough to describe the JSON you want from Claude. The Claude C# SDK builds the JSON schema from that type, transforms it, and converts every text block in the reply into an instance of the type. This is how the SDK exposes structured outputs (schema-following responses). The type is supplied as the type argument of the generic `Create<T>()` overload on `client.Messages`.

```csharp
var response = await client.Messages.Create<ContactInfo>(new MessageCreateParams
{
    Model = Model.ClaudeOpus5_6,
    MaxTokens = 1024,
    Messages = [
        new UserMessageParam { Content = "John wants an Enterprise demo. Extract the details." }
    ],
});

public record ContactInfo
{
    public string PlanInterest { get; set; } = "";
    public bool DemoRequested { get; set; }
}
```